**Comparing `enrollment.status == "completed"` never matches for Claude Academy data, even for people who finished. Why?**

In a Claude Academy enrollment from the Admin API, `status` is an object, not a string. The value to compare is `status.type`:

```json
"status": {
  "type": "in_progress"
}
```

Check whether `status.type` equals `completed`. That status is final, and it is the only one that carries a second field, `status.completed_at`, the time in UTC when the member completed the course. Other statuses don't have the field at all. Even on a `completed` status, `completed_at` is `null` when the date isn't known, so decide completion from `status.type` rather than from the presence of a date.